What can a client get back when its connection to a Claude Managed Agents (beta) session times out during a reply? It can recover every buffered event emitted while it was away, including a finished `agent.message`. It cannot recover the `event_delta` fragments of the live preview, since missed deltas can't be re-requested. The recovery works by opening the stream again and overlapping it with a fetch of `GET /v1/sessions/{id}/events`, deduplicated by event ID. This procedure is called the consolidation pattern.